Every handler for a streamed Claude Messages API response needs a branch for the case where a safety classifier ends the output early, because that behavior is permanently active. Part of the text may already be on screen when it happens, and the API can't take that text back. In the Python SDK, the branch reads the final message of a `stream` opened with `client.messages.stream`, and `messages` is the conversation history:

```python
response = stream.get_final_message()

if response.stop_reason == "refusal":
    messages.pop()
    print("\n[This response was stopped. Try rephrasing your message.]")
```

This always-on behavior is called a streaming refusal, and `"refusal"` in `stop_reason` is its marker.